# Pull request: add a model allow-list for Claude Models on Google Cloud (Anthropic managed)

**Summary.** Our config loader accepts any string as a model ID. This change rejects IDs that the offering doesn't list, so that typos fail at startup.

```python
OFFERED = {
    # Fable
    "claude-fable-5-2", "claude-fable-5-1", "claude-fable-5",
    # Opus
    "claude-opus-5-6", "claude-opus-5-5", "claude-opus-5",
    "claude-opus-4-8", "claude-opus-4-7", "claude-opus-4-6",
    # Sonnet
    "claude-sonnet-5-6", "claude-sonnet-5-5", "claude-sonnet-5",
    "claude-sonnet-4-6",
    # Haiku
    "claude-haiku-5-5", "claude-haiku-4-5-20251001",
}
LIMITED = {"claude-mythos-5-2", "claude-mythos-5-1", "claude-mythos-5"}
DEPRECATED = {"claude-opus-4-5-20251101"}
```

**No translation table.** The offering uses the Claude API's model IDs as they are, so these strings match the ones in our direct Claude API code.

**Why three sets.** `OFFERED` holds Claude Fable 5.2, 5.1 and 5, Claude Opus 5.6, 5.5, 5, 4.8, 4.7 and 4.6, Claude Sonnet 5.6, 5.5, 5 and 4.6, and Claude Haiku 5.5 and 4.5. `LIMITED` holds Claude Mythos 5.2, 5.1 and 5, which have limited availability. `DEPRECATED` holds Claude Opus 4.5, which is still offered but deprecated, so the loader accepts it with a warning.

**No dates in the code.** The offering follows the Claude API's lifecycle schedule and has none of its own, so the warning tells the reader to check the Claude API's model deprecation dates.

**What this doesn't catch.** An ID on the list can still fail at request time. When our Anthropic organization lacks access to the requested model, the API returns a 404 `not_found_error`. The existing handler for that error stays in place.

**Reviewer note.** Two IDs end in a date, `claude-haiku-4-5-20251001` and `claude-opus-4-5-20251101`. Please check both character by character.